A deal team meets tomorrow morning, and the in-house counsel supporting it has one evening to form a first view of the target's contracts. Running all 21 standard questions on every agreement is more than the meeting needs.

The M&A diligence column reference in the tabular-review skill of the corporate-legal plugin, in Anthropic's claude-for-legal repository, recommends a cut for a time-pressured initial screen. It says that 6 columns answer 80% of the early deal questions:

1. `counterparty`
2. `effective_date`
3. `term`
4. `change_of_control`
5. `assignment`
6. `termination_for_convenience`

Together they show who the other party is, when the agreement took effect, its initial term, how it treats a change of control of the target, whether the target can assign it and who can terminate without cause. The reference advises running these first and expanding the "M&A Diligence — Standard" schema once the deal team has prioritized.